**Reading a network share in Claude Code without the prompt**

To stop Claude Code from prompting on files that live on a network share, give the share a local path before reading it, so that Claude doesn't use an address like `/net/fileserver/notes.txt` or `\\server\share\file`. On macOS and Linux, mount the share somewhere local, for example beneath `/Volumes` or `/mnt`, and work from that directory. On Windows, assign the share a drive letter and hand the drive to Claude Code when it starts, using the `--add-dir` flag, shown here in PowerShell for drive `Z:`:

```powershell
claude --add-dir Z:\
```